**Exercise: read this Messages API call (Python SDK)**

```python
client = anthropic.Anthropic()

response = client.messages.create(
    model="claude-sonnet-4-6",
    max_tokens=1024,
    inference_geo="us",
    messages=[{"role": "user", "content": "Name three uses for a hash map."}],
)
print(response.usage.inference_geo)
```

The call goes to the first-party Claude API from a workspace that allows every inference geo.

*1. What does `inference_geo="us"` ask for?* It asks that model inference for this request run only in US-based infrastructure.

*2. Where does the argument go?* It is a top-level argument of `client.messages.create`, on the same level as `model`, `max_tokens` and `messages`.

*3. What does the last line print, and why is it useful?* It prints the `inference_geo` field of the response's `usage` object, which reports where inference actually ran. For this call the value is `us`. In the JSON response, the field sits beside `input_tokens` and `output_tokens`.

*4. Which other value can the parameter take?* There is one more, `"global"`, which is the default. Under `"global"`, inference may run in any available geography for optimal performance and availability.

*5. Is `claude-sonnet-4-6` a valid model for this call?* Yes. The parameter is supported on Claude 4.6 and later models, a group that also includes `claude-opus-4-6`, `claude-opus-5-6` and `claude-haiku-5-5`.

*6. What happens if the model is swapped for one older than Claude 4.6?* The request fails with a 400 error because it includes `inference_geo`. The parameter has to be removed for such a model.